# Code review: a Ruby SDK weather tool for the tool runner

This change adds a weather tool to an app that calls Claude Opus 5.6 through the Ruby SDK's beta tool runner, the helper that executes tool calls and continues the conversation.

```ruby
require "anthropic"

client = Anthropic::Client.new

class GetWeatherInput < Anthropic::BaseModel
  required :location, String, doc: "The city and state, e.g. San Francisco, CA"
  optional :unit, Anthropic::InputSchema::EnumOf["celsius", "fahrenheit"],
           doc: "Temperature unit"
end

class GetWeather < Anthropic::BaseTool
  doc "Get the current weather in a given location"
  input_schema GetWeatherInput

  def call(input)
    JSON.generate({temperature: "20°C", condition: "Sunny"})
  end
end

runner = client.beta.messages.tool_runner(
  model: Anthropic::Model::CLAUDE_OPUS_5_6,
  max_tokens: 1024,
  tools: [GetWeather.new],
  messages: [{role: "user", content: "What's the weather like in Paris?"}]
)

runner.each_message do |message|
  message.content.each do |block|
    puts block.text if block.is_a?(Anthropic::Beta::BetaTextBlock)
  end
end
```

**Input model.** The parameters live in an `Anthropic::BaseModel` subclass, as they should. `location` is declared with `required`, and `unit` is `optional` with its two values listed in `EnumOf`.

**Tool class.** All three pieces of an `Anthropic::BaseTool` subclass are present: `doc` for the description, `input_schema` for the parameters and `call` for the implementation. No handwritten JSON schema is needed, since the SDK converts the definition itself.

**Return value.** Encoding the hash with `JSON.generate` is the right way to hand back structured data as a string. The values are still placeholders. A real lookup would read the city as a method on the input, `input.location`.

**Runner.** The `tools:` array holds an instance, `GetWeather.new`, which is correct. The `each_message` block prints only text, because it filters on `Anthropic::Beta::BetaTextBlock`.